Someone pastes a worker's configuration into a chat channel, and the paste includes the value that lets the worker poll its queue. Waiting for Anthropic to cancel that value quickly is not an option, because fast revocation of a leaked environment key is something Anthropic cannot do for a self-hosted Claude Managed Agents environment. The team that runs the worker has to rotate it. The value in question is `ANTHROPIC_ENVIRONMENT_KEY`, recognizable by its `sk-ant-oat01-` prefix, and its proper home between uses is a secrets manager.